**Q: Does the Claude desktop app with Claude Code run on an Intel Mac or an ARM Windows laptop? I assume Linux is out.**

Both of your machines are covered, and Linux isn't entirely out. The Claude desktop app, the standalone app that includes Claude Code, has a macOS download for Intel and Apple Silicon. Windows has two downloads, one for x64 and one for ARM64, so choose the ARM64 download for that laptop.

On Ubuntu or Debian, the app is in beta, and you install it with apt. Once it's installed on any of these systems, open Claude, sign in, and click the **Code** tab to use Claude Code.